**Q: Where do the login tokens live for the built-in GitHub and Microsoft 365 connectors? I clicked Disconnect, but GitHub CLI is still logged in.**

That is the expected behavior. For the built-in Microsoft 365 and GitHub servers in Claude Desktop on third-party (3P) deployments, the user signs in from the app, and the tokens are stored encrypted on the device. One exception applies: when you sign in to GitHub with GitHub CLI, GitHub CLI keeps the token instead. **Disconnect** in connector settings signs you out of the connector, but it does not sign you out of GitHub CLI, so that session remains after you disconnect.